Some estate-plan problems give no warning when they go wrong. An ex-spouse who remains the beneficiary on file, or a minor named directly without a trust/UTMA wrapper, would send an asset in the wrong direction. A trust meant to hold a meaningful share of the estate may never have been funded. Because such items "fail silently and are the most consequential," the estate-and-tax-brief skill in Anthropic's Claude for Financial Advisors plugin places them in the High tier, above Medium and Low.